**Q: Am I right that a Prospector result won't come with lead scores or engagement history?**

Yes. The Common Room plugin's account-research skill states that Prospector, the place it looks up companies missing from your Common Room workspace, has no signals, scores or activity. The skill tells Claude not to infer any of them, so a briefing on such a company shouldn't contain a guessed score or an assumed activity trend.

What Claude does request from Prospector is the company's description, employees, revenue range, sub-industry, technologies and location. Those fields are to be labeled as Prospector and kept separate from Common Room data, so you can tell where each value came from.